**`cache_creation_input_tokens` on request one of the four-breakpoint pattern (Claude Messages API)**

`cache_creation_input_tokens` is the usage field for tokens written to the cache in Claude prompt caching. On the first request of the four-breakpoint pattern, it includes the tokens of every cached segment: tools, instructions, RAG (retrieval-augmented generation) documents and conversation history. The companion field `cache_read_input_tokens` is 0 for that request because there are no cache hits. In the Python SDK, `print(response.usage.model_dump_json())` displays both values.